# Decision guide: choosing a Claude Code model under ZDR

An organization on Claude for Enterprise with Zero Data Retention (ZDR) has its Claude Code prompts and responses processed without storage by Anthropic, except where law or combating misuse requires it. Model choice in such an organization depends on whether the model is a Covered Model, one that requires data retention by default.

**You want Claude Fable 5.2, Fable 5.1 or Fable 5.** All three are Covered Models. The Covered Models policies, not Claude Code, decide whether a ZDR organization or workspace can use them. If yours can't, the `/model` picker leaves them out or marks them disabled, and the server refuses requests for them however the client is configured.

**You want Claude Opus 5.6.** The default model on most plans is also a Covered Model. Using it under ZDR takes Anthropic's confirmation that your organization is eligible for its own internal use, plus acceptance of any required terms. Ask your Anthropic account team about eligibility.

**You want any other model.** Models outside these four remain available in Claude Code under ZDR. Opus 5.5 is one of them.

**You need to keep working after a rejection.** When Claude Code prints `In order to access this model, your organization or workspace must have data retention enabled.`, run:

```text
/model claude-opus-5-5
```

That command moves you to Opus 5.5. A repeat of the message means the model needs changing where it was originally set.